**Q: I'm starting a custom video app with the Zoom Video SDK for Web. Does it matter what order I make the setup calls in?**

It matters a great deal. The video-sdk/web skill in the Zoom plugin, part of Anthropic's knowledge-work-plugins repository, describes a strict five-step lifecycle for the Zoom Video SDK for Web and warns that violating it causes silent failures. You create the client, initialize it, join the session, get the media stream, and then start video or audio:

```javascript
const client = ZoomVideo.createClient();
await client.init('en-US', 'Global', options);
await client.join(topic, signature, userName, password);
const stream = client.getMediaStream();
await stream.startVideo();
await stream.startAudio();
```

Step four carries its own warning: the stream is fetched only after the join.